**The `sni` field of an srt-proxy `req` frame**

`sni` appears in a `req` frame, the message `srt-proxy` of Anthropic Sandbox Runtime sends its decider for each request, only when the request is inside a terminated tunnel and the client sent a server name. Otherwise the field is left out, never sent empty. Its absence covers two cases: a plain-HTTP request, or a TLS request from a client that named no server, such as one that connected by IP address. Because the frame has no scheme field, only `port` can separate them, and a missing `sni` is not proof of plain HTTP.